**Hi! I'd like a per-run list of the agent threads in my Java dashboard. How do I know which thread goes under which run?**

Build the mapping when threads are created. In Claude Managed Agents (beta), each agent in a workflow run works in its own session thread, and a run's threads are the ones whose `session.thread_created` event carried that run's `workflow_run_id` (`workflowRunId` in Java). Store each such thread under that run ID.

Later, thread status events arrive on the session's event stream, and each one names its thread in `session_thread_id`. In Java that field is `sessionThreadId`; PHP calls it `sessionThreadID`, and C# and Go call it `SessionThreadID`. Look that thread up in your mapping to place the status under the right run.